SEP-2106, the Model Context Protocol (MCP) proposal created 2026-01-06 and now Final, called for three edits to the MCP tools specification. First, the statement that `structuredContent` (a tool result's structured output field) is "returned as a JSON object" was to be removed. Second, the text was to clarify that the field can hold any JSON value conforming to the tool's `outputSchema`. Third, examples demonstrating array responses were to be added.